# stdio or HTTP: the two transports of the Managed Agents MCP server

The TypeScript MCP server quickstart for Claude Managed Agents (anthropics/claude-quickstarts, `managed-agents/mcp-server-typescript`) offers the same nine tools over two transports. With stdio the client spawns the server as a local subprocess, and with Streamable HTTP the client reaches it over the network.

| | stdio | HTTP |
|---|---|---|
| File | `src/server.ts` | `src/server-http.ts` |
| Client | Claude Desktop and Claude Code only | claude.ai |
| Exposure | Your machine | A public URL gated by a bearer token |

Browser claude.ai can't spawn a local process, which is why it needs HTTP. That path brings three concerns of its own.

**The token.** The server compares it in constant time, never logs it, and answers a wrong one with a bare 401. The quickstart warns against deploying without TLS and says to rotate the token like any API key.

**The headers.** A request gets 421 unless its `Host` header is one that the server was told about, meaning the loopback names by default or the entries in `ALLOWED_HOSTS`. It gets 403 if it carries an `Origin` header missing from `ALLOWED_ORIGINS`. Server-to-server MCP clients send no `Origin`, so that second check only stops browsers. The pair closes DNS rebinding, where a web page you visit resolves its own hostname to `127.0.0.1` and talks to the port of a server on your laptop.

**Silent connections.** While the agent works, nothing is written to the response. Bun closes a connection that has been silent for `idleTimeout` seconds (10 by default), and proxies and load balancers do the same. The server therefore sends an SSE (server-sent events) keep-alive comment every 5 seconds and sets `idleTimeout` to 30. A proxy that still cuts long calls either has an idle timeout shorter than 5 seconds or buffers SSE.